**`client.Beta.Files.Delete` (Anthropic Go SDK)**

`client.Beta.Files.Delete` removes one file through the beta Files API. The Anthropic Go SDK sends it as DELETE /v1/files/{file_id}. Its arguments are a `context.Context`, the file ID as a string and an `anthropic.BetaFileDeleteParams` value. The result type is `*anthropic.BetaDeletedFile`, which differs from the `*anthropic.BetaFileMetadata` that `Upload` and `GetMetadata` return.

```go
client.Beta.Files.Delete(ctx context.Context, fileID string, body anthropic.BetaFileDeleteParams) (*anthropic.BetaDeletedFile, error)
```